When an AWS account, a Google Cloud project or a user profile gets linked to an organization in the Verification Portal, Anthropic's Compliance API logs the event. The entry holds the linked account's identifier in `account_id`: the AWS account ID, the Google Cloud project number, or a user profile ID that looks like "uprof_01HX...". To find these entries among the results of `GET /v1/compliance/activities`, look for the type `verification_portal_account_linked`.